Between an afternoon seminar and office hours, a university lecturer has a gap of fifteen minutes. He has finished the lessons of AI Fluency for educators on Claude Academy and has been putting off the last step, assuming that he needs to block out a free evening for a long exam. He doesn't. The final quiz of AI Fluency for educators contains 6 questions, and Claude Academy lists it as taking about 5 minutes. His fifteen-minute gap is three times the listed length, so he can open the course quiz before his first student arrives, answer the six questions and aim for the passing score of 80% or higher.